A fix was pushed days ago to the public GitHub repository that a craft brewery's ordering agent takes a skill from. The developer has redeployed three times, and the agent still has the old copy.

This is how `ant apply` is meant to work. The `ant` CLI command (version 1.30.0 or later) creates and updates Claude API resources from files, and a skill reference can be a URL of the form `https://github.com/<owner>/<repo>/tree/<branch>/<dir>`. The command downloads and uploads that directory and stays pinned to the commit recorded in the lockfile, `claude-lock.json`, even as the branch moves on.

To pick up the newer commit, run:

```bash
ant apply --upgrade
```

The flag re-resolves skills referenced by GitHub URL. For a private repository, set `GITHUB_TOKEN`. Commit the lockfile afterward so that later runs see the same state.